Access rules that depend on the caller need a plan for tokens that name no caller. In self-hosted Claude Managed Agents with single sign-on, the signed agent token can omit the session's creator for tool listings, for calls made by subagents, and throughout any session that the server API key created, among other cases. An MCP server or gateway enforcing such a rule should reject a tool call whose token has no `actor_sub` claim.